Ending other sign-ins in Claude for Government takes one selection and offers no chance to confirm, because the session is revoked at once. The session being used to do this stays active. To remove just one sign-in, choose **Sign out** on its row in the web portal's **Sessions** tab; to clear all the rest together, choose **Sign out *N* other sessions** under the list.